**The `anthropic_api_key` input of the Claude Code base action**

`anthropic_api_key` is the input through which the Claude Code base action receives an API key for the Anthropic API. The base action, in the `base-action` directory of anthropics/claude-code-action, runs Claude Code within GitHub workflows and supports three providers. The Anthropic API is the default among them, and using it requires a key supplied through this input. AWS Bedrock and Google Vertex AI authenticate differently, with OIDC.